# Reading Spend Limit Increase Requests in the Claude API

The beta organization part of the Claude API includes a resource for spend limit increase requests, which are requests to raise a spend limit. Its four endpoints all sit under the path `/v1/organizations/spend_limit_increase_requests`. Two of them, list and get, read requests. The other two, approve and deny, act on a request. This passage covers the reading half and the status values that describe where a request stands.

The first reading endpoint, List Spend Limit Increase Requests, is a GET call on the base path itself:

```
GET /v1/organizations/spend_limit_increase_requests
```

It lists an organization's spend limit increase requests and puts the most recent first, so the newest requests come ahead of older ones.

The second, Get Spend Limit Increase Request, narrows the view to one item. The caller adds the request's identifier to the path in place of `{spend_limit_increase_request_id}`, and the endpoint retrieves that single request:

```
GET /v1/organizations/spend_limit_increase_requests/{spend_limit_increase_request_id}
```

A request's state is expressed by the type `BetaSpendLimitIncreaseRequestStatus`, which permits exactly three string values:

```
BetaSpendLimitIncreaseRequestStatus = "approved" or "denied" or "pending"
```

The values `"approved"` and `"denied"` name the two outcomes, while `"pending"` is the state that the approve and deny endpoints are described as acting on. Code that handles the status therefore has three cases to cover.